**I heard you always have to rename a tool, like `lookup` to `lookup_v2`, to change its schema mid-chat. Still true?**

It holds only without the `inline-tools-2026-09-15` beta. On the Claude API, editing a tool's text in `tools` during a conversation breaks preserved thinking, because replayed `thinking` blocks are checked against the earlier request content. Without the beta, no append-only form can express a change under the same name, so a new name such as `lookup_v2` is the only way to offer the changed text.

With `inline-tools-2026-09-15` enabled, keep the name `lookup` and append a `tool_addition` that carries the new definition. The earlier definition stays as sent, and the thinking remains valid.